**Should I write a helper that canonicalizes MCP URLs (lowercase, drop the final slash) before saving vault credentials?**

For those differences, no helper is needed. Claude Managed Agents (beta) pairs a vault credential with a Model Context Protocol (MCP) server by URL, and it normalizes both sides first: the credential's `mcp_server_url` and the `url` declared on the agent. Normalization lowercases the scheme and the host, removes a default port, and strips trailing slashes. So `HTTPS://Docs.Example.org/mcp` and `https://docs.example.org/mcp/` count as one server, and spelling out the default port changes nothing either. What normalization won't bridge is a different path, a different subdomain or a non-default port. Amazon Bedrock is a separate case, because AgentCore Gateways replace server URLs there.